**Q: Got a 404 on a federal download in the anthropics/healthcare fraud-detection skill. Now what?**

A: According to the skill's `REFERENCE-DATA.md`, the filename pattern has shifted, which the NCCI, PFS (Physician Fee Schedule) and AOC (add-on code) files do every few quarters. Find the current filename by searching data.cms.gov or the dataset's CMS landing page, such as `cms.gov/medicare/coding-billing/…` or `cms.gov/medicare/payment/fee-schedules/physician`. Then bump the URL template in `SOURCES`, the definition in `scripts/fetch-reference.js` that holds each data source's spec. Leave the `ingest` spec unchanged unless the shape of the file changed too.